`attested` is a value of the `action` field on `org_security_control_attestation_updated` activities from Anthropic's Compliance API Activity Feed. It means that an attestation was recorded for a control that did not have one. An attestation is a person's recorded statement about a security control, and `action` reports what happened to it. The control itself, one recommended setting or practice, is named in `control`:

```json
{
  "control": "directory_sync_enabled",
  "action": "attested"
}
```